analyzing-financial-statements, a custom skill for Claude in Anthropic's claude-cookbooks repository, is used in three steps. First, the user provides financial statement data: the income statement, balance sheet and cash flow. Second, the user specifies which ratios to calculate, or uses "all" for a comprehensive analysis. Third, the skill calculates the ratios and returns them with industry-standard interpretations.